**My scheduled deployment takes a `system.message` in `initial_events`, so I assumed a Claude Managed Agents session would too. And can I preload a tool result the same way?**

Neither works. In Claude Managed Agents (beta), the `initial_events` array on session creation differs from the one on a scheduled deployment: the session's version doesn't accept `system.message`.

Tool-related replies are excluded because they respond to an agent turn, and none exists yet when the session is being created. That rules out `user.tool_confirmation`, `user.tool_result` and `user.custom_tool_result`. `user.interrupt` is also refused, as there is no turn for it to stop. The only types a session's `initial_events` takes are `user.message` and `user.define_outcome`.